Gradient Labs prioritizes resolution rates over a sole focus on automation percentages. By resolution, the company means handling a customer query end to end without human intervention. Anthropic's case study on the Claude-powered financial services support platform quotes Dimitri Masin of Gradient Labs on the point: "We focus on achieving 80-90% resolution rates, which leads to real operational savings."